Claude has asked for a memory operation in a `tool_use` block whose `id` is `toolu_01D5E6F7G8H9I0J1K2L3M4N5`, and the application has executed it on storage it controls. What goes back must carry the outcome and repeat that identifier:

```json
{
  "type": "tool_result",
  "tool_use_id": "toolu_01D5E6F7G8H9I0J1K2L3M4N5",
  "content": "..."
}
```

This reply, with the `id` echoed in `tool_use_id`, is the `tool_result` block that the Claude API memory tool expects for Claude 4 and later models.